**Claude Opus 5.5 refuses my thinking budget and also refuses to switch thinking off. Is reasoning depth simply fixed now? (PHP)**

It's still adjustable, but the control lives outside the `thinking:` argument. On Claude Opus 5.5, Opus 5.6 and Sonnet 5.6, thinking is always on. Both `['type' => 'enabled', 'budgetTokens' => N]` and `['type' => 'disabled']` return a 400, the latter at every effort level.

In the Anthropic PHP SDK, you set how deeply these models think through the effort setting in the `outputConfig:` argument of `$client->messages->create(...)`. Effort defaults to `medium` on all three. For `thinking:` itself, either leave the argument out or send `['type' => 'adaptive']`, which is equivalent on these models.